Which permissions should go on the key? A developer at a concert-ticketing platform is filling in an access request for two jobs: one logs who changed Claude security sign-offs, and the other fetches today's pass or fail state.

The jobs read two parts of the Compliance API, both covering the Security posture page of a Claude Enterprise organization, and each needs a Compliance Access Key with a matching scope.

| Job | Reads | Scope |
| --- | --- | --- |
| Change log | Security posture activities in the Activity Feed | `read:compliance_activities` or `read:org_audit` |
| Today's state | Security posture current-results endpoint | `read:compliance_org_data` or `read:org_audit` |

A key holding only `read:compliance_activities` suits the change log but not the results endpoint, and one holding only `read:compliance_org_data` is the reverse. The `read:org_audit` scope appears in both rows, so it satisfies either job.